**The main agent looks fine, yet the session won't start**

Starting a Claude Managed Agents (beta) session can fail with a 400 error even when the session's own agent, with overrides applied, has acceptable tool names. The check reaches further: it also covers agents listed in `predefined_agents` under `subagents` and under `workflows` (`predefinedAgents` in Java and PHP, `PredefinedAgents` in C# and Go). Sessions created earlier see no effect. What triggers the refusal, on the main agent or on any of those listed agents, is a custom tool whose name starts with `ant__`.